Analysts using a sales dashboard ask its assistant for a big export, then think of a follow-up request. The developer currently holds those follow-ups in a local queue until the export finishes, and the analysts wait.

With async tools in Claude Managed Agents (beta), the queue can go. Async tools let the client run a slow custom tool in the background, and a message can be sent to the session while that call is still running. A message is a `user.message` event whose `content` holds a text block. In the Python SDK, where `client` is an `Anthropic()` instance and `session_id` names a session created with async tools turned on:

```python
def send_message(text: str) -> None:
    client.beta.sessions.events.send(
        session_id,
        events=[{"type": "user.message", "content": [{"type": "text", "text": text}]}],
    )

send_message("While that runs, draft a cover email.")
```

The same function sends the session's first message too.